A product manager at a design-tool company notices that his heaviest users are salespeople, and he wonders whether the feature they use is really where their effort goes. He looks for a company that asked the same question and acted on the answer.

Tome did. It began as presentation software, and sales and marketing teams used presentations heavily. Tome then realized that those teams spent even more time researching information for their decks than building them. In Anthropic's case study, Ves Stoyanov, Head of AI at Tome, put it this way: "As we dug deeper into their needs, we realized they spend more time researching what to include in the presentation rather than making the presentation itself." That finding led Tome to evolve from presentations to sales enablement, with an AI sales assistant that uses Claude for account research.